**Admin here. Where do I see how much our developers are using Claude Code? Do I need a separate tool from the one I use for the chat side?**

As a Claude Enterprise admin, navigate to Analytics > Claude Code. That is where the usage analytics for Claude Code live, and it's the place to start when you want to monitor and manage Claude Code across your organization.

You aren't limited to watching one product in isolation, either. Claude Enterprise lets admins monitor usage across all surfaces, meaning both Claude.ai and Claude Code, so you can follow activity from people chatting in Claude.ai as well as from developers working in Claude Code.